Quotes from Tomás's assistant are supposed to follow an internal rate sheet, but the same agent also has web search for market research. He worries that a rival's public price could slip into a quote, and he has been piling "don't look it up" lines into the prompt.

Claude Managed Agents (beta) offers a structural fix: the multiagent coordinator pattern, where one coordinator agent delegates to specialist subagents. Each subagent is a full agent with its own model, prompt and toolset, so a role receives only the tools that its job requires. In the Claude Cookbook sales-proposal example, the researcher gets web search, while the pricing modeler has only the rules file and the seat count. It therefore can't pull a competitor's list price off the web.

Tomás creates a separate pricing agent with `client.beta.agents.create` in the Python SDK, leaves web search out of its `tools`, and lists it in the coordinator's `multiagent` roster.